**Q: There are plenty of numbers for Claude Fable 5.1 advising another model. How does it do when it writes the code itself?**

Anthropic ran that comparison on its internal agentic-coding benchmark, where each repository's own tests grade the work. The released Claude Fable 5.1, working alone at its default effort of `high`, solved 317 of the 370 tasks, a score of 85.7%. The run took place on October 7, 2026 and gave the model one attempt per task. For context from the same benchmark, Claude Opus 5.5 alone scored 86.6% at its default effort, `medium`, measured over five attempts per task.